**Troubleshooting: finding a lesson for a problem in a Claude and Vertex AI project**

These entries point to lessons in "Claude with Google Cloud's Vertex AI", a course on Claude Academy.

*Symptom: you have not yet made a first request to Claude through Vertex AI.*
Start with the module Accessing Claude with the API. The lessons on accessing the API, Vertex AI setup and making a request come first. If the trouble lies later in the exchange, the same module covers multi-turn conversations, system prompts, temperature, response streaming, controlling model output and structured data.

*Symptom: you changed a prompt and cannot tell whether it improved.*
Open Prompt evaluation. It lays out a typical workflow for an eval (short for evaluation), then teaches generating test datasets and running the eval. For scoring, it offers a lesson on model based grading and another on code based grading.

*Symptom: the prompt itself seems vague or disorganized.*
The Prompt engineering techniques module teaches four techniques: be clear and direct, be specific, structure with XML tags, and provide examples.

*Symptom: you are unsure how prompt caching is meant to be used.*
Look in Features of Claude, which covers prompt caching and gives the rules of prompt caching their own lesson. Extended thinking, image support and citations are in that module as well, so questions about them lead to the same place.